**When could AWS-based Managed Agents users schedule deployments?**

October 14, 2026 is the date to remember if your organization reaches Claude through Claude Platform on AWS and wants Claude Managed Agents work on a schedule. Anthropic announced that day that the relevant capability had become available on that platform. The Claude Managed Agents feature to look for goes by the name scheduled deployments.